The Claude Sonnet 5 family gives three different answers to a Messages API request that tries to turn off adaptive thinking, the mode in which the model determines when and how much to think:

* Claude Sonnet 5.6 (`claude-sonnet-5-6`): adaptive thinking is always on and cannot be turned off.
* Claude Sonnet 5.5 (`claude-sonnet-5-5`): adaptive thinking is on by default, and `thinking: {"type": "disabled"}` returns a 400 error. Its `between_tools` type, at `high` effort or below, turns off thinking ahead of the response.
* Claude Sonnet 5 (`claude-sonnet-5`): adaptive thinking is on by default, and `thinking: {"type": "disabled"}` turns it off.